**Q: I used the code-modernization plugin in Claude Code to rewrite an old system. How do I check that the new code really behaves like the old code?**

Run `/code-modernization:modernize-verify`. This command belongs to the code-modernization plugin for Claude Code, published in the anthropics/claude-plugins-official repository. It independently re-checks that the modernized code behaves like the legacy code, and it gives each module exactly one verdict: PROVEN, PARTLY PROVEN or NOT PROVEN. Its arguments are `<system> [module]`:

```
/code-modernization:modernize-verify <system> [module]
```

The system is required and names the legacy code in `legacy/<system>`. The module is optional. When you pass one, only that module is re-run, but every built module is still judged from its current evidence and never from an earlier run.